A hobbyist named Oren notices that a Claude Code session he shared now shows as **Private**, though he never changed it. He selects **Share** to turn it back on and gets "Couldn't share this session. Try again." He tries again, several times, with the same result.

That pair of symptoms matches a link that Anthropic has turned off, which can happen, for example, after an abuse or copyright review. In that case the session appears as **Private**, and any attempt to share it again fails with exactly that message. Despite the wording, repeating the action won't bring it back: a share link for a Claude Code cloud or Remote Control session that Anthropic turned off is one of the cases that can't be restored.